# Choosing the claims an Anthropic federation rule should match for an Azure managed identity

A federation rule matches the claims of the Microsoft Entra ID token that an Azure workload exchanges for a Claude API access token. For v2.0 tokens, four claims are candidates. Tokens with `ver` of `1.0` use different names and values.

The audience is mandatory. The `aud` claim contains the client ID of the tenant's Claude API audience registration, the `<APP_ID>` GUID, and the rule's `audience` field has to be exactly that value.

The caller is normally identified by `oid`, which authorizes one specific managed identity. Its value is the identity's **Object (principal) ID**, repeated in `sub`. Searching Entra app registrations will not find it, because a managed identity has only a service principal. Look on the Azure resource's **Identity** page or, for a user-assigned identity, on the managed identity resource's **Overview** page.

The alternative is `azp`, the calling identity's client ID. It suits the case where every workload sharing one app registration should be authorized. A managed identity has an `azp` of its own, so the result there is the same as matching `oid`.

The tenant claim, `tid`, is for defense in depth. The issuer URL, `https://login.microsoftonline.com/<TENANT_ID>/v2.0`, already fixes the tenant.

An `oid` match succeeds only when the workload fetches the token of the intended identity. Adding `client_id=<IDENTITY_CLIENT_ID>` to the token request picks among several user-assigned identities, and Azure's recommendation is to include it every time. Omitting it has two possible outcomes. A resource with a system-assigned identity enabled falls back to that identity without warning, and the `oid` match fails. A resource without one sees the request itself fail as soon as a second user-assigned identity is attached.